**Break reminders and quiet hours in Claude**

Claude offers two optional controls for people who want to put boundaries on the time they spend with it: break reminders and quiet hours. Both are in beta on the Free, Pro, Max, and Ultra plans, and a user enables them in Claude's settings.

The two controls respond to different things. A *break reminder* concerns the amount of time. Once the user has spent a chosen amount of time with Claude in a day, it gives a gentle nudge. *Quiet hours* concern the calendar and the clock. They are windows that the user has set aside for something else, and Claude adds light friction during them.

Neither control is a hard lock. A break reminder doesn't end access for the day, and quiet hours don't shut Claude off for the length of the window. In both cases the user can always continue past the reminder. Someone looking for a setting that makes Claude impossible to use at certain times won't find it in these two features, because the decision to stop or keep going stays with the user.

These controls should also be kept apart from the usage limits that come with a Claude plan. Break reminders and quiet hours are boundaries that a person chooses for themselves, and they are separate from plan limits. A person on the Pro plan who sees a break reminder is seeing the result of their own setting: it tells them that the daily amount of time they picked has passed, which is a different matter from their plan's usage.